**Side by side: a business analysis prompt and a diagnostic support prompt for Claude**

Two multidocument prompts for current Claude models (including Claude 4.6 and later, and Claude Haiku 4.5) share one skeleton and differ in what they request.

The shared skeleton has an outer `<documents>` tag with one indexed `<document>` per file. Inside each, `<source>` gives the file name, other metadata can have subtags of its own, and `<document_content>` holds the text:

```xml
<documents>
  <document index="1">
    <source>{{FILE_NAME}}</source>
    <document_content>
      {{FILE_TEXT}}
    </document_content>
  </document>
</documents>

{{REQUEST}}
```

| | Business analysis | Diagnostic support |
| --- | --- | --- |
| Opening role line | None | AI physician's assistant who helps doctors diagnose possible patient illnesses |
| Files | `annual_report_2023.pdf`, `competitor_analysis_q2.xlsx` | `patient_symptoms.txt`, `patient_records.txt`, `patient01_appt_history.txt` |
| Position of the request | After `</documents>` | After `</documents>` |
| Tags requested in the answer | None | `<quotes>`, then `<info>` |

The business prompt asks for the result directly: "Analyze the annual report and competitor analysis. Identify strategic advantages and recommend Q3 focus areas."

The diagnostic prompt inserts a step. Claude has to find quotes in the patient records and the appointment history that are relevant to the reported symptoms and put them in `<quotes>` tags. Working from those quotes, it then lists in `<info>` tags everything that would help the doctor reach a diagnosis. Quoting first helps Claude focus on the relevant content of long documents and ignore the rest.

Both prompts use identical tag names for identical purposes, which follows the practice of keeping names descriptive and consistent across prompts. Both also nest their tags to match the hierarchy of collection, document and content.